Server-side fallback behaves in two specific ways alongside Resumable Messages. Server-side fallback is the beta feature of the Claude Messages API in which a fallback model takes over a refused request. With Resumable Messages turned on, that fallback model starts the interrupted text again. And a request that resumes after `max_tokens` or after the server timeout gets no fallback at all.